**I'm new to this. I added a local MCP server that launches with npx, and the Claude Agent SDK says "failed". Where should I start looking?**

Two common causes apply to a setup like yours. The first is missing environment variables. Any tokens or credentials that the MCP (Model Context Protocol) server requires have to be set. For a stdio server, which runs as a local process, check that the `env` field in its configuration matches what the server expects.

The second is a server that isn't installed. When the server's command is `npx`, verify that the package actually exists and that Node.js is in your PATH. Either problem can leave the server with `"failed"` status in the `init` system message at the start of the query.